At a design agency, help desk technician Solveig notices something odd on a studio workstation. The company switched off all local Claude Desktop tools last week, yet a designer is still running one. He had signed out of his work account and signed in with his own.

The agency used **Block all desktop extensions**, a beta control on Enterprise plans that needs Claude Desktop 4.29.0 or later and turns off desktop extensions (local MCP servers) for members. That choice follows the account and not the machine, so a person using a personal account on the same computer isn't blocked.

Covering every account on the workstation takes a device key, a setting that a device management tool installs on the computer and that applies whichever account signs in. An IT administrator sets `isDesktopExtensionEnabled` to `false`, and installed extensions stop loading there while new installs are prevented.